Suppose a call to the Claude API from PHP receives 429 Too Many Requests. With default settings, the Anthropic PHP SDK may send that request twice more, for at most three attempts. The same handling covers 409 Conflict, 408 Request Timeout, any 5xx server error, timeouts and connection errors. This behavior is the SDK's default retry policy.